A freelance web designer set up Claude Code through npm a while ago. Lately npm keeps refusing her with permission errors, and she has been pasting commands from forum threads in the hope that one of them sticks.

When Claude Code was installed with npm and the permission errors are specific to npm, the remedy is to leave npm and switch to Claude Code's native installer. It runs as a single shell command:

```bash
curl -fsSL https://claude.ai/install.sh | bash
```

A permission error from the native installer itself is a different problem. In that case the target directory, meaning the folder that the installer is writing into, may not be writable, so its permissions are what she should check. Knowing which tool produced the error tells her which of the two fixes to follow.